Code that needs the removed member's ID after a call to the Claude API's Remove User endpoint will find the same value twice in the response. The field to read is `user_id`. The duplicate is a deprecated field that always matches it, named `id`, and callers are directed to use `user_id` in its place.